A library system's cataloguing assistant needs a cost review, but the reviewer's attempt to load Anthropic's Pricing page errors out. Her organization does have a credential for the Usage and Cost Analytics API (individual accounts have none), so she can work out what it actually pays per token.

These effective realized rates come from two reads over one identical range:

```
GET /v1/organizations/analytics/cost
GET /v1/organizations/analytics/usage
```

She divides each `/cost` amount, which is in cents, by the matching token count from `/usage`. Both ends of the range sit on UTC midnights, and `ending_at` is at or before the earlier `data_refreshed_at` the endpoints returned. Both reads are grouped by `model` and `service_tier`, `/cost` also by `token_type`, and `priority` rows are dropped. Her report also states that the Pricing fetch failed.